API credentials must be stored where a Claude Managed Agents agent can't get to them, or approvals of custom tool calls lose their force. With the credentials, the agent can send the `user.tool_confirmation` for a call that it made itself. The component that would then run the tool goes by the earliest confirmation for a call, regardless of its sender. That component is the session tool runner, which the Python, TypeScript and Go SDKs provide for executing custom tools.